Two kinds of traffic make up the Claude API bill of a subtitle-translation service: live requests that repeat a long style guide, and a back catalog that can wait. The founder knows only that Claude Fable 5.1 costs $10 per million input tokens and $50 per million output tokens, and she wants to compare models for both jobs.

The full Claude price list, at https://platform.claude.com/docs/en/about-claude/pricing, includes prompt caching rates and batch discounts. On Claude Fable 5.1, a legacy model, a 5m cache write costs $12.50 per million tokens, a 1h cache write $20 and a cache read $0.25. The Batch API takes 50% off input and output.

Cache read prices vary by model. A read costs 2.5% of the base input price on Claude Fable 5.1 but 5% on Claude Opus 5.6, so she looks up each model separately.